Tobias, a platform engineer, keeps an Admin API key for his Anthropic organization scripts. He adds a step that looks up how an outside identity is allowed into the organization, reuses the same key, and the lookup does not work.

His key is the problem. The beta Get Federation Rule endpoint of the Claude API, `GET /v1/organizations/federation_rules/{federation_rule_id}`, does not accept Admin API keys. It needs an OAuth access token with the `org:admin` scope, and there are two places to get one. The first is a login command:

```bash
ant auth login --scope org:admin
```

The second is a workload identity federation rule, meaning an authorization rule that binds an external OIDC identity to Anthropic and mints an OAuth access token for its target. With an `org:admin` token from either route, Tobias sends it as the bearer value in the `Authorization` header.